**Q: My Python MCP server uses numpy, and I want to ship it as an MCPB bundle to both Mac and Windows users. Am I right that I'd need numpy built for each platform?**

Yes. The build-mcpb skill in the mcp-server-dev plugin says that native extensions, with numpy as its example, must be built for each target platform. MCPB is a local MCP server packaged with its runtime, and a Python bundle carries its dependencies in a vendored subdirectory, filled with `pip install -t server/vendor -r requirements.txt`. For numpy, what goes in there has to be built for macOS and for Windows if you target both. Because of that per-platform work, the skill advises avoiding native dependencies if you can.